**Reviewing a PR: to pick up a paused turn on a Claude API message thread, my teammate resends the system prompt and points `previous_message_id` at the turn's first response. Approve?**

Request two changes. With Resumable Messages (beta), the continue request must reference the latest paused response, and it leaves out both `system` and `tools`. The `messages` array is empty, `model` and `max_tokens` are still set, and the resumption token goes inside `resumption`:

```json
{
  "model": "claude-opus-5-6",
  "max_tokens": 32768,
  "messages": [],
  "thread": { "type": "continue", "previous_message_id": "msg_01XFDUDYJgAACzvnptvVoYEL" },
  "resumption": { "type": "enabled", "token": "Er0BCkYIBxgC..." }
}
```

The `msg_` value stands for the ID of the most recent paused response. Check that the request also carries the `message-threads-2026-08-12` and `resumption-2026-10-08` beta headers.